A frontend developer's site returns a friendly "page not found" screen for unknown paths, and it does so with a success status. She checked only the status code of her verification URL, saw `200`, and assumed she was ready to publish her MCP server.

For HTTP authentication with the official MCP Registry (in preview), the status is not enough. The body of `/.well-known/mcp-registry-auth` must be the proof record, the line printed by the `mcp-publisher` login command, and it can be at most 4096 bytes:

```text
v=MCPv1; k=...; p=...
```

A `200 OK` that carries an HTML error page fails. She does not need to worry about a trailing newline her editor added, because surrounding whitespace and trailing newlines are trimmed and do not by themselves cause a signature mismatch. She should avoid editing or wrapping the public-key data after `p=`.